The ID of the AWS account hosting your organization fills every `<AWS_ACCOUNT_ID>` in the sample customer-managed encryption key (CMEK) policy for Claude Platform on AWS. One such spot is `arn:aws:iam::<AWS_ACCOUNT_ID>:root`, the principal that receives `kms:*` through `AccountRootAdmin`. Another is the `aws:SourceArn` pattern under `ArnLike`, which is the sole condition on `kms:DescribeKey`. That describe permission sits in a separate statement called `AllowClaudePlatformOnAWSDescribe`.